**Auto-answering one MCP form and showing the dialog for the rest**

To reply automatically to exactly one form from an MCP server in Claude Code, a bash script compares the form's field names with the expected list. A match on `["project_key"]` produces an `accept` carrying `DOCS`. Every other request yields no output, which leaves it to the user's dialog.

```bash
#!/bin/bash
input=$(cat)
fields=$(jq -c '.requested_schema.properties // {} | keys' <<<"$input")

if [ "$fields" = '["project_key"]' ]; then
  jq -n '{hookSpecificOutput: {hookEventName: "Elicitation", action: "accept", content: {project_key: "DOCS"}}}'
fi
```

Registered as a command hook, this script runs on the `Elicitation` event, which fires when a server asks for input mid-task.